**I've done enough deals to know consents don't always come from the PA. Does the claude-for-legal material-contract-schedule skill account for that, say for a government contractor target?**

It does. The material-contract-schedule skill in Anthropic's corporate-legal plugin notes that regulated-industry overlays can add consent requirements that live outside the purchase agreement (PA). It names healthcare, defense, financial services, telecom and government contracting. If a deal involves any of these, Claude is told to research the applicable anti-assignment or novation rules and cite the controlling rule. The skill's examples are federal contracts, government contracting novation and sector-specific consent statutes.

It also observes that deal structure matters: whether the transaction is a stock deal, an asset deal or a merger can change how a prong of the Material Contract definition is interpreted.